**Q: I've got a failing test. Should I track down the bug myself first and then tell Claude Code exactly which lines to change?**

You can hand it the symptom instead. The primary workflow in Claude Code is that you describe what's going wrong, and Claude investigates and proposes a fix. For a failing test, paste the error into a prompt like this one:

```
This test is failing: <paste the error>. Find the cause and fix it.
```

Claude Code reads files on demand, so the error text doesn't need any attachments alongside it. To review the fix as a diff before it's applied, use manual mode: press Shift+Tab until the status bar shows "manual mode on," because new terminal and VS Code sessions start in auto mode by default.